**Five mistaken beliefs about the Access Transparency transparency log**

The transparency log is a beta, append-only record of Access Transparency events, available to eligible customers through Anthropic's Compliance API. Its checkpoints are signed notes that state the log's origin (its name), size and root hash. Each belief below leads to a faulty verifier.

**"A good signature means the checkpoint is mine."** A valid signature from a key in Anthropic's published key fingerprints shows that Anthropic's transparency log service issued the checkpoint. The tie to one organization comes from the origin line inside the signed text, so that line has to match the `axt.anthropic.com/<organization UUID>` string you derive yourself.

**"The `key_hash` identifies the key and the log."** It is only a selector that matches a key to a signature line: the first 4 bytes of SHA-256 over the DER `SubjectPublicKeyInfo`. Unlike the name-dependent key ID that signed notes define for Ed25519 keys, it does not vary with the origin.

**"Only the first three lines are signed."** The signature covers all bytes before the blank line, including the trailing newline. Extra lines after the root hash are signed too, even though a verifier ignores those it does not understand.

**"A key always appears in `log_keys` before it signs."** That holds for a planned rotation. Anthropic can also add a key next to the current one, and `GET /v1/compliance/transparency_log/keys` lists an added key after it has started signing.

**"Signed data is safe to serve from a shared cache."** Responses may be cached by the requesting client alone. They always carry `private` in `Cache-Control` plus `Vary: x-api-key`, and no shared cache belongs in front of these endpoints.